**Does Claude watch my Google Calendar in the background, or only when I ask it something?**

As a rule, Claude reads your calendar through the Google Calendar connector only when your request calls for it. There are two exceptions:

* **Claude Duet** checks your connected apps every few hours.
* **Claude Meetings**, which is in beta, also uses your Google Calendar connection and works differently.

If you use either of those, the "only when your request calls for it" rule doesn't describe their access. Separately from when it reads, Claude by default doesn't prompt you before reading once the connector is connected.